**Q: First time setting up workload identity federation with the Claude API. How do I create a federation issuer and then confirm that it shows up?**

Create it with a `POST` and check it with a `GET`, both on the collection path from the Claude API's beta reference:

```
POST /v1/organizations/federation_issuers
GET /v1/organizations/federation_issuers
```

The first is Create Federation Issuer and the second is List Federation Issuers. Sort out authentication before you start: each call needs an OAuth access token with the `org:admin` scope, and Admin API keys are not accepted. That token comes from `ant auth login --scope org:admin` or from a workload identity federation (WIF) rule.